**Attributing tokens to each model after a Claude Fable 5 fallback**

Anyone splitting token counts between Claude Fable 5 and Claude Opus 4.8 needs more than the top-level figures in a Messages API response. When server-side fallback (beta, Claude API and Claude Platform on AWS) retries a classifier-blocked turn, two models may have been involved, yet the top-level `usage.input_tokens` counts input a single time for the whole turn. The top-level `usage.output_tokens` corresponds to the answer. The exact breakdown by model, with input, output and cache token counts for every attempt, is kept in the array named `usage.iterations`.